**Are toolset tools available to Claude by default?**

In a Managed Agents agent defined with the Anthropic Terraform provider, the tools of `agent_toolset_20260401` are available to Claude by default, because the controlling Boolean is true when left unspecified. One caution applies after a value has been set: deleting the line leaves the current value in place, though a later edit or move of the list entry can reset it. The setting is `tools.agent_toolset_20260401.default_config.enabled` on the `anthropic_beta_agent` resource.

```terraform
default_config = { enabled = true }
```